A training coordinator hears that the marketing staff were asked for feedback inside Claude while her own team saw nothing. She asks a developer whether the questionnaire went to everyone or only to some people.

The developer can check the Claude API's compliance activity feed. A `claude_survey_created` activity records that an organization admin launched an in-app survey to its chosen audience, opening it either immediately or at a scheduled start time.

```
GET /v1/compliance/activities?activity_types[]=claude_survey_created
```

The boolean `all_members` answers her question. When it is true, the survey was opened to every member of the organization. When it is false, the survey was opened to members who, at launch, were in any of the selected groups, departments or cost centers. Matching any one selection is enough, and membership at launch is what counts.